Anthropic Academy is where Anthropic's Claude partners page, claude.com/partners, sends people who want to get Claude certified. The pointer appears under the heading "Get Claude certified." It sits on the same page that presents the Claude Partner Network, Anthropic's program for partners building an enterprise AI practice, and the Partner Portal for existing partners.